**Our plugin review queue is noisy. I'd like to drop every `warn` result, since those are just the low-severity ones. Any objection?**

One: `warn` covers two different situations in the Claude Enterprise Plugins API. A `content_scan.assessment` of `warn` can mean the scan found something that does not block use. It can also mean that the scan failed and was then allowed in claude.ai. Filtering out `warn` hides both kinds, so do it only if you accept every failed scan that gets allowed there.

To sort the queue instead, read `content_scan.reason`. For `warn` and for `fail` alike, it names the scan's main concern, such as `guardrail_tampering`. It is `null` if the scan reported no concern, so those entries need their own handling.